A script that manages members with an API key will be refused once it touches service accounts, federation issuers or federation rules in the Claude Admin API. Those endpoints are OAuth-only, so the credential has to be an `org:admin` bearer token. The SDKs and the `ant` CLI read that token from `ANTHROPIC_AUTH_TOKEN`. When `ANTHROPIC_API_KEY` is set as well, they use the API key instead of the token.